Generating a Zoom App Deeplink, changing an app's pre-approval setting, adding app allow requests for users, updating an app's request status, and enabling or disabling user app subscription are account-level Marketplace operations in Zoom. One classic OAuth scope covers them together with creating, deleting and updating apps by manifest. The Zoom plugin's scope reference in anthropics/knowledge-work-plugins names it `marketplace_app:write:admin`, "View and Manage marketplace app information for the account".